POSIX cron is the syntax of the `expression` field in a Claude Managed Agents scheduled deployment (beta header `managed-agents-2026-04-01`), the object that starts agent sessions on a recurring schedule. Its five fields come in the order `minute hour day-of-month month day-of-week`, and a minute is the finest granularity available. The companion field `timezone` takes an IANA identifier, such as `"America/Los_Angeles"`.

```json
"schedule": {
  "type": "cron",
  "expression": "0 20 * * 5",
  "timezone": "America/New_York"
}
```